**Comparison: Core Credit Inputs and Unstructured Data in Moody's Credit MCP**

Moody's Credit MCP, which is listed on the Claude marketplace, draws on two sets of material that its listing describes in different roles. One set is combined to form the core, and the other enhances that core.

| | Inputs that are combined | Data that enhances them |
|---|---|---|
| Contents | Entity information, Moody's Ratings proprietary ratings and research, probability of default metrics | Unstructured data |
| Examples given | Financials, ownership and management (for entity information) | Company filings, earnings transcripts, news, macroeconomic trends |

The listing's itemized data inventory covers similar ground. It includes global entity firmographics and identifiers, entity hierarchies and ownership structures, and detailed global entity financials. It also includes credit ratings and research from Moody's Ratings, as well as expected default frequency. Economic data and research, news and media, and annual reports complete the list of eight.

The two sets are not offered separately. Moody's Credit MCP presents a unified layer that spans the core credit data categories commonly used in risk assessment, and through it the product offers financial analysis, default risk metrics and qualitative insights. The listing claims a benefit from this design: with structured and unstructured credit inputs in a single interface, data-to-insight workflows become faster. It adds that this supports more rigorous, consistent credit assessment and the continuous monitoring of entities, markets and portfolios.